Asking questions of business data in natural language, and having an AI assistant run the query and the analysis, is the stated purpose of the Zoho Analytics MCP Server. In the Claude marketplace, this server appears under the name Zoho Analytics Cloud. The address of its listing is claude.com/marketplace/plugins/zohoanalytics, where the description reads: "Zoho Analytics MCP Server lets AI assistants query and analyze business data using natural language."